**How to Run a Review with the Optibot Code Review Plugin in Claude Code**

Optibot Code Review, a plugin in the Claude marketplace, adds AI-powered code review to Claude Code. Its listing says that it finds security vulnerabilities, business logic issues and production-breaking bugs before the code ships. You operate it by asking Claude in ordinary language.

**Step 1: Set up access.** To sign in, tell Claude:

```
log in to optibot
```

If you need a key for continuous integration (CI), say this instead:

```
create an optibot API key for CI
```

**Step 2: Ask for a review.** Pick the request that matches the code you want checked. The listing offers these three prompts to try:

```
review my changes with optibot
```

```
use optibot to compare my branch against main
```

```
run optibot review on this diff file
```

**Step 3: Read the results.** Every Optibot review returns a summary of what changed and a set of file-level inline comments. According to the listing, the feedback points to specific lines, gives file paths and comes with actionable fix suggestions.

**Step 4: Keep the quota in mind.** Optibot usage has a daily quota, and each review tracks your usage against it.